**What did Anthropic add to Claude Enterprise for security teams in November 2026?**

On November 5, 2026, Anthropic announced four groups of security and admin features for Claude Enterprise. The security center compares an organization's settings with Anthropic's recommended configuration. Inference hooks, which send prompts and tool calls to data security tools for a check, became generally available. Centralized management gives a company one admin console for company-wide settings. The new access controls cover signing members out through the Admin API, a self-serve IP allowlist, and blocking personal and other outside Claude accounts in Claude Desktop on managed computers. These features are available for Claude Enterprise, with some exceptions during beta that the Help Center lists.